**We run services in four languages. Is the Bedrock bearer-token setting spelled the same in every Anthropic SDK?**

No, each SDK names it differently. A bearer token lets a client reach Claude on Amazon Bedrock without AWS credentials, and it goes here:

| SDK | Setting | Where it lives |
|---|---|---|
| Python | `api_key` | `AnthropicBedrock` |
| TypeScript | `apiKey` | `AnthropicBedrock` |
| C# | `BearerToken` | `AnthropicBedrockApiTokenCredentials` |
| Go | `BearerAuthTokenProvider` | `aws.Config` |

Go differs most: its field takes a provider rather than a string, built with `bedrock.NewStaticBearerTokenProvider("your-bearer-token")`. Anthropic's examples also set a region such as `us-west-2` next to the token, using `aws_region` in Python, `awsRegion` in TypeScript, and `Region` in C# and Go.